**I got a basic "Hello!" working with `@anthropic-ai/bedrock-sdk`, but I want to go further. Where do I learn the rest? Is it a completely separate library with its own way of doing things?**

It is not built separately. The Anthropic SDK for AWS Bedrock (`@anthropic-ai/bedrock-sdk`) extends the main Anthropic TypeScript SDK, `@anthropic-ai/sdk`. For that reason, the README of the main SDK, in the `anthropics/anthropic-sdk-typescript` repository on GitHub, is the place to look for more details on how to use the Bedrock SDK.

Keep the destinations straight while you read: the main package targets the direct Claude API at api.anthropic.com, and the Bedrock package reaches the Claude API via AWS Bedrock using the `AnthropicBedrock` client.